**Self-test: thinking across tool calls on Claude Platform**

The questions concern Anthropic's tutorial on building an agent that reasons between tool calls, whose Python SDK code runs on `claude-opus-5-6`. Thinking blocks are the parts of a response that hold Claude's reasoning.

**1. A loop trims each thinking block before resending the history. What happens?**
The Claude API returns a 400 error. Editing or rebuilding thinking blocks in a tool loop is rejected, so they must go back exactly as received.

**2. Claude writes "I'll start with the product record." before a tool call. How does it print?**
It prints as text, unless the note is a progress update. A progress update prints as thinking.

**3. How many Sonnet and Haiku models does the tutorial list?**
It lists four Sonnet models (`claude-sonnet-4-6`, `claude-sonnet-5`, `claude-sonnet-5-5`, `claude-sonnet-5-6`) and two Haiku models (`claude-haiku-4-5-20251001`, `claude-haiku-5-5`).

**4. Name the supported Opus models from oldest version number to newest.**
They are `claude-opus-4-5-20251101`, `claude-opus-4-6`, `claude-opus-4-7`, `claude-opus-4-8`, `claude-opus-5`, `claude-opus-5-5` and `claude-opus-5-6`.

**5. Which family includes a preview model?**
Mythos does: `claude-mythos-preview` appears beside `claude-mythos-5`, `claude-mythos-5-1` and `claude-mythos-5-2`. The Fable entries are `claude-fable-5`, `claude-fable-5-1` and `claude-fable-5-2`.

**6. True or false: the feature is stable only on the Claude API.**
False. It is also stable on Microsoft Foundry, Claude Platform on AWS, Amazon Bedrock, Amazon Bedrock (bedrock-runtime), and Claude Models on Google Cloud in both the Anthropic-managed and Google-managed forms.

**7. Is it eligible for zero data retention (ZDR)?**
Yes, with one caveat: restrictions apply to Covered Models.